**What changes when PHP code moves from the direct Claude API to Bedrock?**

*Today it's `new Client()` and `model: 'claude-opus-5-6'`. Give me the diff for Amazon Bedrock.*

The client class, the model ID format and, in your case, the model itself all change. The Anthropic PHP SDK's client for Bedrock's Messages-API endpoint is `Anthropic\Bedrock\MantleClient`, which takes the region as `awsRegion:`.

```php
use Anthropic\Bedrock\MantleClient;

$client = new MantleClient(awsRegion: 'us-east-1');
```

Model IDs on Bedrock start with `anthropic.`, for example `model: 'anthropic.claude-opus-5-5'` for Claude Opus 5.5. Prefixing your current ID won't help, because Claude Opus 5.6 isn't on this client. Claude Sonnet 5.6, Claude Fable 5.2 and Claude Mythos 5.2 are absent as well. Also run `composer require aws/aws-sdk-php`, which the client needs to read AWS credentials from the environment.